An automation job at a weather-data startup updates the identity providers registered with its Claude organization. It can change most of them, but not the GitHub Actions entry that the job itself signs in through.

A restriction in Claude Platform's Workload Identity Federation (WIF) Admin API explains this. A federation issuer registers an OIDC identity provider, and a federation rule binds an issuer to a service account with an `oauth_scope`. An OAuth caller cannot update an issuer that backs a rule whose `oauth_scope` is anything other than `workspace:developer` or `workspace:inference`. The job's own rule has the scope `org:admin`, so its issuer falls under the limit.

Before sending `POST` to `/v1/organizations/federation_issuers/{issuer_id}`, the job can check which rules an issuer backs. In the Python SDK, `client.organization.federation.rules.list` accepts an `issuer_id` filter for that.